A developer inherits a customer-support app built on Zoom Contact Center, and several things misbehave at once. She wants a list of known failure patterns before reading through the Zoom documentation. The Zoom plugin, a partner-built Claude plugin in the GitHub repository anthropics/knowledge-work-plugins, carries one inside its Contact Center skill: a troubleshooting guide titled "Common Drift and Breaks". It is organized by symptom and covers five of them: engagement context that is missing, Campaign SDK methods that throw, a native service that does not respond, a rejoin flow that fails, and behavior that changed after a release. Under each symptom the guide gives three likely causes and three numbered checks, so she can match what she observes to a heading and work down the list. The file sits at `partner-built/zoom-plugin/skills/contact-center/troubleshooting/common-drift-and-breaks.md`.